**Our VMs reach the Claude API with one token exchange. Why does the AKS version of the same service need two?**

The token an Azure Kubernetes Service (AKS) pod starts with doesn't come from Microsoft Entra. On AKS, Workload Identity Federation (WIF) through Entra uses Entra Workload Identity, which links a Kubernetes service account to a user-assigned managed identity. Kubernetes projects a service account token into the pod, and the cluster's OpenID Connect (OIDC) issuer signs it. When the issuer you registered with Anthropic is your Entra tenant, the pod has to trade that projected token for an Entra-issued one first. Only then does it have something to exchange at Anthropic's `POST /v1/oauth/token`. A VM's managed identity gets an Entra token straight from the platform endpoint, so it skips that step.